**Order of steps for a new project**

Create the claude.ai project, label it with its cost code, and only then let the team start. Reversing the last two steps leaves the early usage without that code, and adding the label afterward won't pull it in, because each piece of usage keeps the value its project had at that moment. The label is a project tag, and the Usage and Cost Analytics API groups cost by it in a beta available to Claude Enterprise organizations with access to project tags.